**After adding a server-side tool, my hand-rolled Go loop sometimes quits with the work half done. `StopReason` equals `anthropic.StopReasonPauseTurn`. What's going on?**

That stop reason, `pause_turn`, means a server-side tool reached its iteration limit, and the turn can be continued. With the Claude Go SDK, append the paused assistant response to the history using `resp.ToParam()`, then send the request again. Bound the retries: the pattern below permits 5 consecutive resumes, fails after that, and resets the counter when a response isn't paused. If a response has a container, send its ID on every later request too.

```go
// pauses := 0 is declared before the for loop
messages = append(messages, resp.ToParam())
if resp.StopReason == anthropic.StopReasonPauseTurn {
    pauses++
    if pauses > 5 {
        log.Fatal("turn still paused after 5 resumes")
    }
    continue
}
pauses = 0
```